A platform engineer named Anneliese wrote a script that queries a slow inventory service and prints a five-line report. In Claude Desktop on 3P (third-party mode), colleagues saw only the heading above the message box, and on bad days the script was cut off.

Both symptoms follow from the output rules of `sessionStatusLine` (since version 4.4212.0), the key that runs a program and displays its result. Claude shows only the first non-empty line, up to 200 characters. The program has 10 seconds and 64 KiB of output; past either limit, Claude stops it.

Anneliese should print the one line that matters first and finish well inside 10 seconds. For emphasis she can use color, since ANSI codes 31 to 36 and 91 to 96 set it. This Python line uses code 32:

```python
print("\033[32mInventory service OK\033[0m")
```